An application built for Claude Sonnet 4 that edits files through the text editor tool needs three changes for Claude Sonnet 5.6. Remove the code for the `undo_edit` command, name the tool `str_replace_based_edit_tool`, and use the only version the newer model takes, `text_editor_20250728`. Applications that also rely on code execution have a fourth step, which is moving to `code_execution_20260521`.